# Decision guide: log out of Claude Code only, or log out of Claude everywhere?

If you used your Claude account to authenticate into Claude Code, there are two ways to end that sign-in, and they differ in how much else they end.

| | Log out of all active sessions | Remove the Claude Code authorization token |
|---|---|---|
| Claude Code | Logged out | Logged out |
| Your Claude account elsewhere | Signed out across all devices | Stays signed in |

**Choose the full logout when you want every session gone.** It is done in Settings > Account on the web version of Claude, and it isn't currently available in the iOS or Android apps. Claude Code is signed out along with the rest, and so are tokens created with `setup-token` for continuous integration (CI). Your API keys are outside its reach: logging out of all active sessions doesn't affect them.

**Choose token removal when only Claude Code should be logged out.** Removing its authorization token leaves you signed in everywhere else. Look in two places, in this order:

1. **Settings > Account.** Claude Code sign-ins made with your Claude account are listed here with your other sessions, and you can view them and log out of them.
2. **Settings > Claude Code.** Use this page if the sign-ins aren't listed under Account. It is where you manage authorization tokens, and clicking the trash can icon removes a token and logs you out of Claude Code.